**Q: Web fetch tool on the Claude API: PHI allowed or not?**

Not allowed. Anthropic's feature eligibility tables rate the web fetch tool "Yes" for zero data retention (ZDR) but "No" for HIPAA, and the HIPAA Implementation Guide (trust.anthropic.com/resources) marks it as not covered. Keep protected health information (PHI) out of it.

The trap is that nothing may appear to go wrong. A ZDR arrangement doesn't block web fetch, so the request can succeed normally. That success isn't evidence that your Business Associate Agreement (BAA) covers the tool, because being ZDR eligible and being covered under a BAA are two different statuses. For any other feature you plan to use with PHI, check the guide as well as the tables.